**Artifacts installed as apps in Claude Desktop: which settings show whether that's allowed and what the apps can ask for?**

Look at three Boolean entries in the response of the Anthropic Compliance API endpoint `GET /v1/compliance/organizations/{organization_id}/settings`.

`artifact_install_as_app_enabled` tells whether members can install artifacts as apps in Claude Desktop.

`artifact_app_permissions_enabled` tells whether artifacts installed as apps can ask members for permission to use desktop features, such as notifications and keyboard shortcuts.

`artifact_app_full_access_enabled` tells whether those apps can ask members for full access to their computer.

The last two describe what an installed app may request from a member. Desktop-feature permissions and full computer access are reported by different flags, so check each one instead of inferring one from the other.